When more than 100 people in an organization use Claude, the **Top users** table on the **Analytics** page of the Claude government organization admin portal leaves some of them unlisted, because it shows at most 100 users individually. To see everyone with usage, switch to the **Breakdown** tab, which is in beta, and set **Group by** to **Member**.